While planning how to separate her clients' Claude traffic, Lena, a product manager at an appointment scheduling platform, drafts a spreadsheet of client names, emails and addresses. She expects that she will have to hand it to Anthropic.

She can discard the spreadsheet. User profiles, the per-customer identifiers a platform sends with each request, don't require sharing identifying information about end customers, whether to create a profile or to use one. Anthropic gives every profile an opaque ID, and that ID contains no customer details.

One firm warning applies to any platform: never put protected health information (PHI) in a user profile. The user profiles API isn't a HIPAA-eligible service.